Noor's bookshop plugin for Claude Code looks up orders by number. Her stand-in for the order service returns the same canned text for every lookup, and she has no way to see how the plugin copes with an outage.

Mock files in `claude plugin eval` (Claude Code v2.1.269 or later), the Markdown files that answer for MCP tools, support substitutions in their body. `{{input.<field>}}` inserts a field from the tool call's input, and `{{file:fixtures/{input.<field>}.json}}` inserts the contents of a fixture file beside the mock:

```markdown
Order {{input.order_id}}: {{file:fixtures/{input.order_id}.json}}
```

For the outage test, she puts a mock under that case's own `mocks/` directory and sets `error: true` in its frontmatter, which returns the body as a tool error:

```markdown
---
error: true
---

Order service unavailable
```